Who draws the video is the choice behind the two rendering paths in the Zoom Video SDK for Windows. If the SDK should do the drawing, the application takes the Canvas API, reached by calling `GetVideoCanvas()`. If the application should do the drawing itself, it takes the Raw Data Pipe, reached by calling `GetVideoPipe()`. Both calls start from the same kind of object, the `IZoomVideoSDKUser` that represents a participant.